Retired tunnels can still be found in the Claude Console. Say you are tidying up a workspace and want to see which MCP tunnels (the research preview feature of Claude Platform, available on request, for reaching private MCP servers) have already been archived. Open the MCP tunnels page, pick the workspace in the sidebar, and change the list filter. Two choices include archived tunnels: **Archived** and **All**.